**Q: I added a Sentry connector for Claude Tag and figured it stays off until I choose channels. But Claude is using it in a channel I never picked. Is that a bug?**

It's the expected behavior if you added it from the **Claude's connectors** tab. The first credential added for a service from that tab goes on the **Slack** row under **Assign access** on the connector's page, in the **Access** column. The **Slack** row covers every workspace and channel, so they all have the credential until you restrict it.

To narrow it, clear the credential's checkbox in the **Slack** row's **Access** picker, use **Add place** for each workspace or channel that should keep it, and click **Save changes**. Only the first credential behaves this way. A second credential for the same service starts off everywhere until you choose where it applies.